**Q: With Nimble's Web Expert skill, I'm expecting a wall of raw page text back, and that I'll have to switch render settings myself when a page is stubborn. Correct?**

Neither expectation matches how the Nimble plugin for Claude describes it. The Web Expert skill, which handles immediate data retrieval, returns its results as structured data tables. For difficult pages it uses what the plugin's listing calls automatic render-tier escalation: the skill moves up to a higher rendering tier by itself when a page is hard to handle. The escalation is automatic, so it isn't a step the user has to trigger, and the output arrives in table form.